Claude Code usage analytics, the feature that reports how an organization uses Claude Code, is limited by role on Team and Enterprise plans. On a Team plan, Owners and Primary Owners have access. On an Enterprise plan, access extends to Owners, Primary Owners and Admins, with a seat requirement: a Chat + Claude Code seat when the Enterprise plan is usage-based, or a Premium seat when it is seat-based.